An event planner's scheduling bot requests weather for two cities in one turn. The contractor who maintains it generates a fresh label for every answer he sends back, and nothing ties an answer to the request behind it.

Model Context Protocol (MCP) sampling pairs them by identifier. A `ToolUseContent` block, the assistant's request to call a tool, carries a unique `id`. The `ToolResultContent` block that returns the outcome has a `toolUseId`, which MUST match the ID of a previous `ToolUseContent`. The contractor should copy the value rather than invent one:

```json
{ "type": "tool_use", "id": "call_abc123", "name": "get_weather", "input": { "city": "Paris" } }
```

```json
{ "type": "tool_result", "toolUseId": "call_abc123", "content": [{ "type": "text", "text": "Weather in Paris: 18°C, partly cloudy" }] }
```

Both types are deprecated as of protocol version 2026-07-28 (SEP-2577) and remain in the specification for at least twelve months.